The `erp-scope.md` file, a reference file of the `onboarding` skill in the Claude for Manufacturing plugin, closes with a sample `### ERP scope` section showing how a plant's ERP answers are written into its plant profile. The sample has nine lines: Record types, Subsidiary, Locations, Parts, Part revision, Cost fields, Production work orders, Source of truth, and RFQ stale after. Values such as the subsidiary Example Manufacturing (ID 3), the locations Fairview Plant and Fairview FG, and the dates and names shown are invented examples, not real plant data.